`web_fetch_result` is the type of the `content` object inside a `web_fetch_tool_result` block in the Claude API. It holds the `url` and a nested `document`. When the fetched item is a text article, the document's `source` has `type` set to `text`, `media_type` set to `text/plain`, and the article itself in `data`. The enclosing block also carries a `tool_use_id`, which repeats the `srvtoolu_` ID of the `server_tool_use` call that requested the fetch.

```json
{
  "type": "web_fetch_result",
  "url": "https://example.com/article",
  "content": {
    "type": "document",
    "source": {
      "type": "text",
      "media_type": "text/plain",
      "data": "Full text content of the article..."
    }
  }
}
```